Before a management presentation, an expert network call, a customer reference, or an advisor session during due diligence, a deal team can have targeted questions, reference benchmarks, and red flags generated for it. In the Private Equity plugin for Claude, listed in the marketplace on claude.com, this preparation is the job of the `dd-meeting-prep` skill.